**A CEL expression on a Claude Tag allow or block rule**

Some domain entries in a Claude Tag Bundle test requests against a Common Expression Language (CEL) expression in addition to their lists. Having such a condition puts the entry out of reach for API edits: it can be listed and fetched, yet neither changed nor removed through the Claude Tag API (beta; Claude Enterprise organizations only). The entry's `read_only` field is `true`, and the expression itself can be read in `match.condition`.